# Worked example: preparing fields for a Jira Cloud bug report

A developer wants to file a bug that uses a team's select-list custom field and has a formatted description. The calls follow the Jira API reference in the jira-api skill of Anthropic's claude-tag-plugins repository.

**Finding the field.** She knows its display name but not its identifier. `GET /rest/api/3/field/search` with `type=custom` and the name in `query` narrows the list; `orderBy` is also accepted. The alternative is `GET /rest/api/3/field`, which returns all system and custom fields with `id`, `key`, `name` and `schema`. Custom fields follow the pattern `customfield_NNNNN`.

**Finding its options.** Options belong to a context, so she first calls `GET /rest/api/3/field/{fieldId}/context` to see which projects and issue types the field applies to. With the matching `contextId`, she calls `GET /rest/api/3/field/{fieldId}/context/{contextId}/option`.

**Writing the description.** In the v3 API, `description` is Atlassian Document Format (ADF), a JSON tree rooted in a `doc` node of `version` 1:

```json
{"type": "doc", "version": 1, "content": [
  {"type": "paragraph", "content": [
    {"type": "text", "text": "PROJ-99", "marks": [{"type": "link", "attrs": {"href": "https://..."}}]}
  ]},
  {"type": "codeBlock", "attrs": {"language": "python"}, "content": [{"type": "text", "text": "print(1)"}]}
]}
```

The link is a mark on a `text` node, while the code sample is a block node with a `language` attr. She could add a `heading` (level 1 to 6), a `bulletList` or `orderedList` of `listItem` nodes, a `blockquote`, a `rule`, a `table` with `tableRow` and `tableCell`, a `mediaSingle`, or a `panel` whose `panelType` is `info`, `note`, `warning`, `error` or `success`. Besides `link`, the inline marks are `strong`, `em`, `code`, `strike`, `underline` and `textColor`.